**Q: We've used Anthropic's older zero data retention setup for a while. My understanding is that the Enterprise Frontier Safeguards version keeps the per-request classifiers and adds monitoring across requests. Is that right?**

That's correct. To offer legacy zero data retention (ZDR) safely, Anthropic historically relied on classifiers that screen individual requests for misuse. The limitation, according to Anthropic, is that sophisticated attacks generally span multiple queries, so a single request might look harmless when viewed alone. Both legacy ZDR and Enterprise Frontier Safeguards (EFS) ZDR use Claude alignment and real-time classifiers. Only EFS ZDR adds automated safety monitoring, which detects an attack that has been split across requests and creates a case for review.